A business-school student is preparing a class presentation on how large banks use AI in back-office work, and she needs one dated, citable example. Anthropic's article "Morgan Stanley works with Claude to investigate financial differences and help fund administration," dated December 18, 2026, gives her one. It reported that Morgan Stanley worked with Anthropic to create agents that trace information and investigate exceptions. The stated result was more time for finance and fund specialists to spend on work that requires their judgment. The article covers two parts of the firm: the finance staff who close the books each month, and Morgan Stanley Fund Services, which provides key back-office operations for hedge funds. She can cite the title and date and describe both uses.